A verifier of a competition proof can be swayed in two ways, according to Anthropic's math-olympiad skill: reading the solver's reasoning pulls it toward agreement, and seeing what other verifiers concluded adds the bias of social proof. To remove both influences, each verifier is kept blind to the thinking trace and to the other verdicts, so that it believes no one has checked the proof before it. The skill, found in the claude-plugins-official repository, calls this arrangement dual context isolation.